**Won't the Claude API just reject a request with two credentials?**

*I figured an API key plus a customer's bearer token would error out, so we'd notice the mistake right away.*

Don't count on an error. When a request carries both an API key and a Linked billing customer's OAuth access token, the key wins, and the Claude API authenticates the request with it. The token's limit, that it can bill only its own customer, no longer covers that request.

The one exception is the Models endpoints, where such a request can be refused. For raw HTTP calls, put the token in the `Authorization` header as a bearer token and leave out `x-api-key`. Linked billing is part of the Claude Platform OAuth beta, so this behavior can change.